**`Shift+Tab` on a running in-process teammate in Claude Code**

Pressing `Shift+Tab` while viewing a running in-process teammate's session can put that teammate in plan mode. In-process teammates are the ones that run inside your main terminal. When plan mode is set this way, the team lead (the main session) reviews that run's plan, and Claude Code does not approve it automatically. The lead either approves the plan or sends it back for revision. By default, you aren't asked. This applies to Claude Code agent teams, which are experimental and disabled until you set `CLAUDE_CODE_EXPERIMENTAL_AGENT_TEAMS=1`.